**What "The one-liner research agent" builds**

"The one-liner research agent" is a Claude Cookbook recipe published on September 12, 2025. Using the Claude Agent SDK in Python, it builds three research agents, each more sophisticated than the one before:

1. A stateless research agent, which runs one-line queries for independent research tasks.
2. A stateful agent with memory, which conducts multi-turn investigations that build on previous findings.
3. A production module, which offers reusable research functions for integration into applications.